**I thought `thread_not_found` only hit late results. Why would the very first "in progress" result fail on a message thread?**

Two situations affect running results as well as late results in the Claude Messages API. The first is a tool defined by a `tool_addition` block, part of mid-conversation tool changes (beta): expect the 404 `thread_not_found` error for either kind of result for that tool. The second is a result sent after a response that has an unfinished server tool call, MCP connector call, or run of Claude's code. In both cases the error is expected behavior on a thread. Recover by replaying the conversation from your own copy in a new create request that includes the result.